Velocity, according to its listing in the Claude marketplace, is a Shopify app made for B2B (business-to-business) brands that sell through sales reps. The same listing states that the app calculates commission on every order. This description appears with the Velocity for Shopify plugin, which manages reps, teams, customer ownership and commissions in the app.